**Briefing for Managers: Pipeline, Stakeholders and Follow-Up in the Endgame Plugin for Claude**

*What is included.* The Endgame plugin for Claude consists of an Endgame connector, which connects to app.endgame.io, and seven skills named account-brief, call-review, customer-evidence, meeting-follow-up, meeting-prep, pipeline-review and stakeholder-map. This briefing covers three of them, as described in the plugin's Claude marketplace listing.

*Pipeline.* The pipeline-review skill reviews active GTM (go-to-market) pipeline. Managers are among its named scopes, together with reps, teams, segments, regions, accounts and time periods. It is meant for requests about pipeline review, forecast inspection, deal risk or slip risk, so a request to inspect a team's forecast belongs to it.

*Stakeholders.* When the question is who is involved or who to engage, stakeholder-map applies. The skill can build a new stakeholder map or update an existing one. Seven subjects are named for such a map: an account, an opportunity, a renewal, an implementation, a buying committee, an executive relationship and a deal team.

*Follow-up.* Once a meeting ends, meeting-follow-up generates source-backed follow-up. It is not limited to meetings with outside parties, because internal account meetings appear in its list beside customer, prospect, renewal, implementation and partner meetings. A recap, a follow-up email, action items and a CRM (customer relationship management) update are among the requests it is meant for.

*Matching a request to a skill.* A request about deal risk goes to pipeline-review, a request about a deal's buying committee goes to stakeholder-map, and a request for the action items from an internal account meeting goes to meeting-follow-up.